**What's the correct sequence for adding one IPv6 range to our Claude IP allowlist from Python?**

Read first, then write the complete list. The beta IP allowlist Admin API takes updates at `POST /v1/organizations/ip_allowlist`, with two required fields: `ip_ranges`, holding every range the list should contain, and `ip_ranges_version`, copied from your read.

```python
client = anthropic.Anthropic()

current = client.beta.organization.ip_allowlist.retrieve()

allowlist = client.beta.organization.ip_allowlist.update(
    ip_ranges=[*current.ip_ranges, "2001:db8::/48"],
    ip_ranges_version=current.ip_ranges_version,
)
```

This Python SDK code keeps existing entries such as `"198.51.100.0/24"` and adds the new range to them. In a Claude Console organization, run it with an access token. In Claude Enterprise, use an Enterprise Admin API key with `write:ip_allowlist`.